A support engineer needs to test an MCP server as a different user, but her terminal keeps connecting silently with the tokens saved from her last sign-in.

`mcpdo`, the experimental MCP Inspector connection client, offers two ways to discard them:

```bash
mcpdo connect my-server --relogin
mcpdo disconnect my-server --clear-auth
```

`--relogin` (short form `-r`) wipes that server's stored tokens before the connection is made, so a fresh sign-in follows if the server requires auth. It works for HTTP/SSE servers only. `--clear-auth` (short form `-c`) acts at the other end: it closes the connection and removes the stored tokens as well, leaving the next `connect` to sign in from scratch. She picks the first when starting a test and the second when finishing one.